A contractor building a kiosk app for a museum's remote tours has a list of calls for getting his Windows program into a video session. He doesn't know what order they go in.

The Session Join Pattern example in the Zoom plugin (in Anthropic's knowledge-work-plugins repository) sets out four stages for the Zoom Video SDK on Windows:

1. **InitSDK**: initialize the SDK.
2. **AddListener**: register a delegate, the object whose methods receive SDK events, with `addListener`.
3. **JoinSession**: call `joinSession`, passing a JWT as the token.
4. **onSessionJoin**: receive the callback that reports a successful join.

The first three stages are calls that the program makes. The fourth is the SDK calling back into the delegate. This is why the second stage has to come before the third: the example warns that callbacks will be missed if the delegate is added after joining.